Catching up on crypto news inside Claude can mean reading what is happening globally or narrowing the view to one coin. A user researching a coin may also want the fundamentals of the project behind it. Both needs, news at either scope and project fundamentals, are covered by the CoinGecko connector, according to its entry in the claude.com marketplace.